A team building a data-cleaning agent for retailers assembles its container image from a public base image and dozens of open-source packages. One developer suggests skipping the internal review of those dependencies, assuming that Anthropic would flag a tampered package once the agent starts running.

That assumption is wrong for self-hosted sandboxes in Claude Managed Agents (beta), where tools run inside an image that the customer supplies. Anthropic inspects neither the sandbox image nor the runtime, so it cannot verify the worker build. If a supply-chain compromise lands in the image, nothing on Anthropic's side can detect it.

The dependency review therefore stays, because image quality and runtime hardening belong to the team. Recommended practices include dropping unnecessary Linux capabilities, running as a non-root user and using a read-only root filesystem. Limiting outbound traffic to the endpoints the tools require also keeps a compromised tool execution from reaching arbitrary external hosts.